`/law-student:study-plan --update` is one of two triggers for adapting a study plan in the law-student plugin of Anthropic's claude-for-legal repository; the other is any skill detecting that the plan is stale. At either point, the study-plan skill tells Claude to promote subjects with consistently low scores in `priority` and `weekly_hours`, two fields that each subject has in `study-plan.yaml`. Claude is also told to flag weak subtopics within a subject for the next scheduled session on that subject.

```
/law-student:study-plan --update
```